Fuller example configurations for Claude Code are not part of its MDM (mobile device management) deployment templates. They live next door in the anthropics/claude-code repository, in the directory reached from `examples/mdm` as `../settings`. The MDM templates stay minimal: whether the file is JSON, a plist, a configuration profile, a PowerShell script, or an ADMX template, it encodes one shared example. These community-maintained files, which may be incorrect or unsupported, all use the setting named below.

```
permissions.disableBypassPermissionsMode
```